**Q: So if I understand it, Claude is supposed to ask me once whether to send the proposal, and nothing goes out unless I actually say yes?**

That's correct. Two rules in the output template of proposal-builder, a skill in Anthropic's Small Business plugin, cover this. The first tells Claude to end the owner's review with one send question, a single yes-or-change rather than a checklist of options. The template's made-up example closes with: "Send to Dana for signature via DocuSign, or do you want to change anything first?"

The second rule is "Never send without an explicit yes." The template's reason is that a priced document commits the owner's money, calendar and reputation.